**Certificate filtering for Anthropic-managed git**

Claude Code's self-hosted runner builds a certificate file for Anthropic-managed git. In version 2.1.307 (October 21, 2026), that file started to have its trusted certificates filtered as the CLI filters them, so some certificates may be excluded. An operator who wants to know how many were dropped can find the count in a line marked `[runner:warn]`.